Asia Pacific regions fall into three tiers for Messages API routing on Claude in Amazon Bedrock. Jakarta, Singapore, Hyderabad, Mumbai, and Seoul have only Global, which routes dynamically across all available regions. Sydney adds the AU inference profile and Osaka adds JP, each routing among multiple regions within its geography. Melbourne (`ap-southeast-4`) and Tokyo (`ap-northeast-1`) go one step further and accept direct routing to that single region with no inference profile, the option marked "In-region only".